Deepgram, the speech-model company, saw Claude use spread beyond its engineers, according to Anthropic's case study. Non-engineers there stood up their own tools, ranging from ops reconciliations to MVP (minimum viable product) apps built in days. Deepgram's recruiting team was another example: it used Claude Code to handle a surge of applicants.